**`v1,<base64>`: the signature format of Inference hooks**

`v1,<base64>` is the form each signature takes in the `webhook-signature` header, which follows the Standard Webhooks specification. Inference hooks, available only to Claude Enterprise organizations, send this header to the AI security server, the HTTPS service that returns allow or deny verdicts. The base64 part encodes an HMAC-SHA256 computed over `{webhook-id}.{webhook-timestamp}.{raw body bytes}`. The header may hold one value or several, with spaces between them. The server computes its own value, compares it with each in constant time, and accepts the request when any of them matches.